# Questions and answers for third-party Claude Desktop deployments

These answers apply to third-party (3P) deployments of Claude Desktop and describe what the releases from 2026-06-25 to 2026-07-02 added.

**Can Claude search the web in a self-hosted deployment?**
Yes, once an admin sets it up. Version v1.15962.0 (2026-06-25) introduced a managed built-in tool named `websearch`. The admin pointed it at Brave, Tavily, Exa or a custom endpoint in managed config, and it worked in the Code tab as well as the Cowork tab.

**When did Claude Fable 5 become selectable?**
The model picker listed Claude Fable 5 starting with v1.17377.2 (2026-07-01), for organizations that had access to it.

**Where can a user see which model families account for usage?**
The `/usage` card is the place to look. In v1.18286.0 (2026-07-02) it gained a usage breakdown by model family, along with source attribution and usage tips.

**Does the Microsoft 365 connector accept a mailbox settings scope?**
The `scope` field of the built-in Microsoft 365 connector was updated in v1.15962.0 to accept `MailboxSettings.Read`.

**Where do administrators put managed settings on Linux?**
Managed configuration came to Linux in v1.17377.1 (2026-06-30). Administrators provisioned settings in `/etc/claude-desktop/managed-settings.json`, a file owned by root.

**Does Linux use a different settings schema?**
No. The Linux file was validated against the same schema used for the macOS and Windows sources of managed configuration.